**Q: Our self-hosted Claude Managed Agents stack uses an egress Compose file and a custom project name. How should I prep the terminal before running Compose commands?**

Three things. Clear the Anthropic variables, because Compose otherwise hands their values to your server, which then uses them for model calls:

```bash
unset ANTHROPIC_BASE_URL ANTHROPIC_API_KEY ANTHROPIC_AUTH_TOKEN
```

Since you have extra Compose files, name all of them in `COMPOSE_FILE`. The list must include `docker-compose.yml` and, if you have one, `docker-compose.override.yml`:

```bash
export COMPOSE_FILE=docker-compose.yml:docker-compose.egress.yml
```

Finally, export your custom project name as `COMPOSE_PROJECT_NAME`.